When the person is the one connecting each step to the next, exchange by exchange, they are in Chat, which suits quick thinking and bounded conversations even though it can reach their tools. When Claude draws on many tools simultaneously, follows a multi-step plan and hands back a finished result, the work has moved past what file uploads to Chat can fully match. That second mechanism is Claude Cowork.